**Q: So Pacific Community Ventures has already proven its Claude approach in both surveys and loan underwriting?**

Only the survey side had shown results at scale when Anthropic's case study was written. The worker surveys that Pacific Community Ventures (PCV) runs through AIKKA, its voice survey tool, showed what the Claude-based approach can do at scale, with one reaching close to 300 workers. Underwriting is where PCV hopes to see the effect next. That second project is an underwriting co-pilot, in early development at the time, in which Claude will pull qualitative information out of applications to feed PCV's own predictive credit risk model. PCV had set aside two months for testing, with a rollout targeted for late September if all went well.